For a weather newsletter generator, a developer calls the Claude API from Python with hand-built HTTP requests. To link those requests to his OpenTelemetry traces, he has been assembling a tracing header string himself and isn't confident that it is right.

The OpenTelemetry Python package can write that header. `TraceContextTextMapPropagator`, imported from `opentelemetry.trace.propagation.tracecontext`, has an `inject` method that takes the headers dict and adds a `traceparent` header for the active span, meaning the operation currently being traced. This is the way to connect Claude API spans to your own trace when the Anthropic SDK isn't making the call. Alongside `traceparent`, the dict below holds `x-api-key`, `anthropic-version` set to `2026-10-21`, and `content-type` set to `application/json`.

```python
import os

from opentelemetry.trace.propagation.tracecontext import TraceContextTextMapPropagator

headers = {
    "x-api-key": os.environ["ANTHROPIC_API_KEY"],
    "anthropic-version": "2026-10-21",
    "content-type": "application/json",
}
TraceContextTextMapPropagator().inject(headers)  # adds traceparent for the active span
```

He runs `inject` while his own span is active, then sends the request with `headers`.